**Seeing a coordinator and its children write in real time**

Live text from a whole Claude Managed Agents team (beta header `managed-agents-2026-04-01`) takes one stream per thread. In Python, the coordinator's text comes from `client.beta.sessions.events.stream(session.id, event_deltas=["agent.message"], betas=["managed-agents-2026-04-01"])`, whose `event_start`, `event_delta` and `agent.message` events build a preview snapshot. Whenever `session.thread_created` arrives, launch a `threading.Thread` that runs a watcher on `ev.session_thread_id`. Attach it immediately, since missed deltas are never replayed. Thread-stream deltas need `anthropic>=0.118.0`.

```python
from anthropic.lib.sessions import accumulate_managed_agents_event

def watch_child(thread_id):
    snapshot = None
    with client.beta.sessions.threads.events.stream(
        thread_id,
        session_id=session.id,
        event_deltas=["agent.message"],
        betas=["managed-agents-2026-04-01"],
    ) as thread_stream:
        for ev in thread_stream:
            if ev.type in ("event_start", "event_delta", "agent.message"):
                snapshot = accumulate_managed_agents_event(snapshot, ev)
            elif ev.type in ("session.thread_status_idle", "session.thread_status_terminated"):
                break
```